`com.anthropic` is the root under which the Claude API Java SDK arranges its types, one package per purpose. Clients are in `client` and `client.okhttp`. Non-beta request and response types are in `models.messages`, with the Batch API one level down in `models.messages.batches`. Beta flags are in `models.beta`, and beta-endpoint types are in `models.beta.messages`. JSON types come from `core`, and typed exceptions come from `errors`.

```java
import com.anthropic.client.*;
import com.anthropic.client.okhttp.*;
import com.anthropic.models.messages.*;
import com.anthropic.models.messages.batches.*;
import com.anthropic.core.*;
import com.anthropic.errors.*;
```